In the commerce-builder plugin (anthropics/commerce-agents), `/add-commerce-flow` and `/author-commerce-evals` read a record of the project's agent kept in `CLAUDE.md` under `## Commerce agent decision record`. That record notes things such as role, language, the systems behind each backend method, identity and credentials, sessions, flows covered and memory, plus checkout handoff for a shopping agent or approval surface and `require_host_approval` for a merchant agent. Only the auth mechanism goes in; an actual credential never does. `/scaffold-commerce-agent` writes these fields, and for an agent that already exists they are written by Step 2 of `/review-commerce-agent`.